Before allowing or denying a claude.ai upload, an AI security server gets a description of the file (metadata and sensitivity labels), of the person (ID, email address and group names, each one when it's available) and of the context (the app, plus a conversation ID if that app supplies one). Whether the content itself comes along depends on the **Send file content** setting being on. Anthropic delivers all this in one request, the file frame, as part of the file checks beta in Inference hooks for Claude Enterprise.